**Typography in the `<frontend_aesthetics>` prompt**

The `<frontend_aesthetics>` snippet is Anthropic's sample system prompt for improving frontend design from Claude models such as Claude Opus 4.5 and Claude Opus 4.6. Its typography item reads:

```text
- Typography: Choose fonts that are beautiful, unique, and interesting. Avoid generic
fonts like Arial and Inter; opt instead for distinctive choices that elevate the
frontend's aesthetics.
```

Further down, it lists Inter, Roboto, Arial and system fonts as overused families. It also warns the model about converging on common choices across generations, with Space Grotesk as the example, and requests variety in fonts, aesthetics, and light and dark themes.